How does a company learn which Claude Code customizations are worth building, and whether the tool works well with its codebase? Anthropic's answer is to ask the pilot group, meaning the developers who start the rollout, to put in time with Claude Code on common use cases. It calls this the best way to settle both questions. The advice is part of the pilot stage in Anthropic's guide "Scaling agentic coding across your organization."